The rest of a bike-share company's stack already runs on Google Cloud, and an engineer is adding a Claude-powered help desk there. Her setup checklist has two blanks: how narrowly she can scope the place that requests go, and which calendar tells her when the model goes away.

On Claude Models on Google Cloud (Google managed), there are three kinds of endpoint to choose from: global, multi-region and regional. A model such as Claude Sonnet 5.6 is identified there as `claude-sonnet-5-6`.

For the second blank, the Google managed offering sets its own model lifecycle dates. Anthropic's retirement commitments, such as December 21, 2027 at the earliest for Claude Sonnet 5.6, cover the platforms that Anthropic operates. The checklist should therefore track the dates set for the Google managed platform.